A coffee roaster's tasting note generator runs on Claude Models on Google Cloud (Google managed), and its configuration has a model name with an at sign and a date in it: `claude-3-5-haiku@20241022`. Preparing the upgrade, the developer starts hunting for the matching date to put after the new name.

There is none to add. On Claude Models on Google Cloud (Google managed), the Claude Haiku 3.5 ID `claude-3-5-haiku@20241022` is replaced with `claude-haiku-5-5`, exactly as written, to call Claude Haiku 5.5.

Staying put isn't possible, because Claude Haiku 3.5 is retired on that platform. The ID is also only part of the move. The developer first applies the changes that code leaving Claude Haiku 4.5 needs, such as dropping `temperature`, `top_p`, and `top_k`, and then the changes for older Haiku models, including a review of the tasting note prompt.